**Short answers about specific activity types in the Compliance API Activity Feed**

*Someone failed to sign in, so which organization sees the attempt?*
The original is recorded for the parent organization. For `sso_login_failed` and `magic_link_login_failed`, the feed looks at the email address and gives a copy (a separate entry with its own `id`) to the linked organizations of the member who has that address.

*Does each linked organization learn about security setting changes?*
Four types are copied to every organization the setting applies to: `org_sso_toggled`, `org_domain_sso_enforcement_updated`, `org_connector_domain_guard_updated` and `org_compliance_api_settings_updated`. When the change was made on one organization's own settings page, that organization holds the original, not a copy.

*Are all sign-ins tied to a member's account?*
No. Account-level activities, which have a `null` `organization_id`, include `magic_link_login_succeeded` and `social_login_succeeded`, but the `sso_login_*` types are not among them. The remaining account-level types are `user_logged_out`, `account_deleted`, `trusted_device_enrolled`, `trusted_device_credential_rotated`, `trusted_device_revoked`, `step_up_authentication_succeeded`, `step_up_authentication_failed`, `step_up_credential_enrolled` and `claude_user_settings_updated`.

*Why does one `claude_user_settings_updated` entry carry an organization?*
Some do. An entry of that type with an `organization_id` belongs to that organization and isn't treated as account-level.

*When do consent activities show up?*
`user_consent_recorded` and `user_consent_revoked` are returned only if they have an `organization_id`. The date they were recorded makes no difference.

*Can the feed show how an uploaded file was labeled?*
Yes. For files that members upload to a chat or project, it shows their Microsoft Purview sensitivity labels, also called MIP labels.